For a museum's collections catalogue, a developer narrowed a website rule for Claude in Slack to a few URL paths. Now she wants a change-history screen that prints those paths, but the log record gives her only a number.

That number is `path_pattern_count`, a field of the Claude Tag rule events `ccr_agent_proxy_rule_created` and `ccr_agent_proxy_rule_updated` in the Activity Feed. It holds how many path patterns the domain entry has. No rule event holds the text of a path pattern, so the history screen can show a count moving from 3 to 4 between two events with the same `rule_id`, but not which pattern was added. Rewording an existing pattern doesn't show up in that comparison.

The current text comes from reading the domain entry. The feed records changes while the Compliance API is on, and the Claude Tag API is in beta for Claude Enterprise organizations only.